A manual SCIM sync in Claude Enterprise rescans WorkOS, the integration that connects the organization's identity provider, for the full list of members and groups. The rescan establishes an up-to-date baseline. It takes roughly one minute per 100 members in the organization, so a 1,000-member organization needs about 10 minutes to fully resync.